The operations dashboard at a logistics firm shows a single counter labeled "failed", and Kenji, who is on call, wants it broken down by cause. His application uses the `advisor` server tool through the beta Claude Messages API. When that tool fails, the `advisor_tool_result` block holds an `advisor_tool_result_error` as its `content`, and the `error_code` field takes one of seven values: `max_uses_exceeded`, `prompt_too_long`, `too_many_requests`, `overloaded`, `unavailable`, `execution_time_exceeded` or `model_not_found`.

```json
{
  "type": "advisor_tool_result",
  "tool_use_id": "srvtoolu_abc123",
  "content": {
    "type": "advisor_tool_result_error",
    "error_code": "prompt_too_long"
  }
}
```

Kenji can give the dashboard one counter for each of the seven codes. Any advisor error block that his application places in the `messages` of a request uses the same list.